Plugins and MCP servers extend Claude Code subagents, the specialized assistants that handle a type of task in their own context window, in two separate ways. Plugins are a means of distribution: they share subagents across teams or projects. MCP servers widen what a subagent can reach by giving it access to external tools and data.